**What to change in a key policy to restrict Claude workspaces**

To let only listed Claude Platform workspaces use a customer-managed encryption key (CMEK) in AWS KMS, gather two kinds of values. One is the Anthropic organization ID. The other is a compartment ID, which identifies a workspace, for each workspace using the key. Enter them in a policy statement that includes the condition on `kms:EncryptionContext:anthropic:compartment_uuid`. That statement takes the place of the existing one whose `Sid` is `AllowAnthropicCMEKCrypto`.